Finding files and finding text are separate jobs in Claude Managed Agents (beta). Matching files quickly against a glob pattern is the work of `glob`, and searching text for a regex pattern is the work of `grep`. Once a file is located, getting its content from the sandbox filesystem calls for `read`. Swapping one string for another inside it calls for `edit`, and putting a file onto the sandbox filesystem calls for `write`.